**`claude_ai_feedback_collection_enabled` and `claude_ai_ccr_support_sharing_enabled`**

`claude_ai_feedback_collection_enabled` is the Claude Compliance API's name for the admin setting "Rate chats". Its true/false value tells whether members can rate Claude's responses and share that feedback with Anthropic. `claude_ai_ccr_support_sharing_enabled` is another boolean, and it reports whether the Anthropic support access setting for Claude Code sessions is on. Both belong to the effective organization settings, meaning the state in force after all policies apply, retrieved with GET `/v1/compliance/organizations/{organization_id}/settings`.